Claude Platform's Message Batches API (`POST /v1/messages/batches`) works with most Messages API features, including vision, tools and caching, while processing requests asynchronously. The exceptions are specific. A request inside a batch can't set `stream`, `speed` or `fallbacks`, and it can't set `max_tokens: 0`. Async tools are also excluded, which means the wait tool and `status` on a `tool_result`. Tools in general remain supported; the tool exclusion covers those async forms.